Three teams at a logistics software company share one Claude Code plugin, and Helen, who looks after it, hears different requests from each. One wants tight validation, another wants a higher size limit, and the third wants the check off.

Configuration-driven hooks suit this case. In this pattern from the hook-development reference of the plugin-dev toolkit, a hook script reads a JSON file, in the example `.claude/my-plugin.local.json` inside the project directory, and adjusts what it does. The reference recommends the pattern for user-configurable hook behavior, per-project settings, team-specific rules, and dynamic validation criteria.

With the example script, Helen's first team sets `strictMode` to `true`, the second does the same and raises `maxFileSize`, and the third leaves `strictMode` at its default of `false`, which makes the script exit before checking anything.